Dmitri's coding assistant carries long cached conversations on Claude Fable 5. He hesitates to add a backup model for safety-classifier blocks, because he expects to pay a premium to cache the whole prompt again on the second model.

Switching models is normally billed as a cache write: 1.25× the base input-token cost with the 5-minute TTL (cache lifetime), or 2× with the 60-minute TTL. A fallback from Fable 5 to Claude Opus 4.8 is treated differently. The Opus input tokens are billed as if they had already been cached, as a cache read, which for these Opus 4.8 tokens is 10% of the base input-token price.

How Dmitri gets that rate depends on his setup. With server-side fallback (the beta `fallbacks` parameter, on the native Claude API and Claude Platform on AWS) it applies automatically. Without it, the retry must redeem the fallback credit token returned in `stop_details`.